Claude can hold only so much of a conversation in view at any one time. In Claude Desktop on Claude for Government, that amount is counted in short pieces of text called tokens, each about a word or a fragment of a word. The name for this capacity is the context window, and sizes such as 200K or 1M state it as an approximate number of tokens.